**Q: 7-day clock on Safety Cases worries me. On Bedrock, how do we find out a new one has arrived?**

Use S3 event notifications. For a platform offering Enterprise Frontier Safeguards (EFS) on Amazon Bedrock, they take the place of the alerting that the Claude Platform EFS pages describe.

The mechanism matches how Cases are delivered. A Safety Case is raised when automated review finds possible misuse, and on Bedrock it comes only as a file, placed in the bucket under `review-cases/`. A new file there is the event you want to hear about. The 7 calendar days run from the Case's arrival, and whoever holds the bucket is the one who should investigate and save the response, so make sure the notification reaches them.